The Meeting SDK Unreal 5-Minute Preflight Runbook in the Zoom plugin of Anthropic's knowledge-work-plugins repository lists, in its second step, the credentials that a Zoom Meeting SDK integration requires. They are the Meeting SDK app credentials (Client ID/Secret), a Meeting SDK signature/JWT generated on the backend, and the meeting identifiers, which are `meetingNumber` and the password. A ZAK, the credential used in host start flows, is also required when needed.